**Q: Versioning is on for the EFS bucket. Does anything clean up old versions and half-finished uploads, or is that my job?**

The setup file handles it. For customer-owned storage, the Enterprise Frontier Safeguards (EFS, in beta) feature that keeps Sealed Safety Data in your own Amazon S3 bucket, the file from the Claude Console creates these housekeeping lifecycle rules:

| Target | Action |
| --- | --- |
| Old versions under `slab/` and `media/` | Deleted after 3 days |
| Incomplete multipart uploads | Stopped after 7 days |
| Inventory reports | Expired after 14 days |
| Leftover delete markers | Removed |

Transcripts and Safety Case files have separate expiry rules in the same file.